**A chat loop that carries its summary forward**

A long-running Python chat can continue from an automatic summary without special handling for compaction. With the Claude API's threshold compaction beta, include the `compact_20260112` edit on every call and store the full reply rather than only its text. Any `compaction` block (the summary of older context) then travels along inside `response.content`.

```python
client = anthropic.Anthropic()
messages: list[dict] = []


def chat(user_message: str) -> str:
    messages.append({"role": "user", "content": user_message})
    response = client.beta.messages.create(
        betas=["compact-2026-01-12"],
        model="claude-opus-5-6",
        max_tokens=16000,
        messages=messages,
        context_management={"edits": [{"type": "compact_20260112"}]},
    )
    messages.append({"role": "assistant", "content": response.content})
    return next((block.text for block in response.content if block.type == "text"), "")
```